The `budget` object sets a hard dollar limit on what one Claude Managed Agents session may spend. Its `type` is `"limit"`, and `max_list_cost` holds an `amount` and a `currency`. The amount counts cents, which makes `"500"` a $5 cap. In this TypeScript example, `currency` is a variable that holds the currency value.

```ts
const session = await client.beta.sessions.create({
  agent: agent.id,
  environment_id: environmentId,
  budget: { type: "limit", max_list_cost: { amount: "500", currency } }, // $5
});
```

A budget can be set only at creation. Afterward it can be changed or removed.